# DMCA Notice-and-Takedown as the `/ip-legal:takedown` Skill Describes It

Anthropic's GitHub repository anthropics/claude-for-legal includes the ip-legal plugin, titled IP Counsel, and one of that plugin's skills is `/ip-legal:takedown`. The skill does three jobs under DMCA §512, the US notice-and-takedown system for copyright: it drafts a takedown notice, it triages a takedown notice that the user received, and it drafts a §512(g) counter-notice.

The skill's account of the system explains its caution. It calls notice-and-takedown fast, cheap and consequential in equal measure. A takedown, in the skill's description, is a statement sworn under penalty of perjury that gets content pulled without judicial review. A counter-notice is a second sworn statement, one that consents to federal jurisdiction and puts the content back. Either decision can turn into litigation.

Each move has its own mode. The `--send` flag drafts a §512(c)(3) takedown notice, `--respond` triages a takedown that someone else sent, and `--counter` drafts a §512(g)(3) counter-notice. The argument hint shows that context or a file path may follow the flag:

```
<--send | --respond | --counter> [context or path to incoming notice]
```

A user holding a PDF of an incoming notice could type:

```
/ip-legal:takedown --respond ~/Downloads/youtube-takedown-notice.pdf
```

When the command arrives without a flag, the skill tells Claude to ask a single time: "Are we sending a DMCA takedown, triaging one we received, or drafting a counter-notice?"

Completeness matters in both drafting modes. The skill notes that §512(c)(3), which governs takedown notices, and §512(g)(3), which governs counter-notices, are element-by-element statutes. A notice that lacks any required element is defective.